Whether a structured outputs result arrives with a precise type in the Claude TypeScript SDK depends on how the raw JSON schema was declared. Structured outputs make Claude's response match a schema, and `client.messages.parse()` exposes the result as `parsed_output`. An imported or generated schema given to the `jsonSchemaOutputFormat()` helper leaves that field typed as `unknown`. Automatic type inference that follows the schema comes from declaring the schema with `as const`.

```typescript
output_config: {
  format: jsonSchemaOutputFormat({
    type: "object",
    properties: { email: { type: "string" } },
    required: ["email"],
    additionalProperties: false
  } as const)
}
// parsed_output: { email: string } | null
```